Before recommending any training to faculty, Dean Novak asks the same questions: who made it, what is it built on, and who backed it? A lecturer has proposed an Anthropic course on teaching with AI, and the dean wants to know whether working educators had a hand in it.

They did. "AI Fluency for educators," on Claude Academy, is the result of a long partnership between Anthropic and two professors: Rick Dakan of Ringling College of Art and Design and Joseph Feller of University College Cork. The course is based on The AI Fluency Framework by Dakan and Feller. The work was supported in part by Ireland's Higher Education Authority, through the National Forum for the Enhancement of Teaching and Learning. Those names give the dean the authorship, the underlying framework, and the supporter for her recommendation note.